**Uploading a JSON file from disk in Node, labeled as JSON**

*First time using `client.files.upload()` in the Anthropic TypeScript SDK. Is `fs.createReadStream()` enough?*

An `fs.ReadStream` is an accepted form for a file upload, but a stream has no content type, and the SDK sends an untyped upload as `application/octet-stream`. To have the file go out as JSON, wrap the stream in the SDK's `toFile` helper and set `type`:

```typescript
import fs from "node:fs";
import Anthropic, { toFile } from "@anthropic-ai/sdk";

const client = new Anthropic();

await client.files.upload({
  file: await toFile(fs.createReadStream("/path/to/file"), undefined, {
    type: "application/json"
  })
});
```

The `type` belongs in the third argument. The second argument, the file name, is left `undefined` here, and the call to `toFile` is awaited before its result is passed as `file`.